# Design Note: How Versioning Works in an Immutable Log

The Access Transparency transparency log, a beta feature read through the Claude Compliance API, records each event as a leaf whose first byte names a schema version. The schema can grow, yet existing records stay fixed. Several behaviors follow from that pairing.

**Change goes into a new version byte.** Added fields, added event types, and revised rules all ship under a new version. Leaves already written keep their bytes, their version, and their hash permanently. An organization's log can consequently hold `0x01` leaves and `0x02` leaves side by side.

**The version follows the log, not the event's content.** From the point at which a log starts writing a version, all new leaves use it until the next version starts. An event lacking `user_profile_id`, the optional field of `0x02`, still gets a `0x02` leaf during that period.

**The version is visible in one place.** Activity Feed events and proof responses do not state it. It appears only in the leaf bytes inside an entry bundle, the run of consecutive leaf entries served at `GET /v1/compliance/transparency_log/tile/entries/{index}`. Verification proceeds without it: the verifier rebuilds the event under each version whose fields include every optional field the event has as a string, and accepts a match on any of them.

**Optional fields are still protected.** Trying several versions does not let an edit slip through. When an optional field such as `user_profile_id` is stripped from, inserted into, or modified in the served event, the event fails on any verifier that rebuilds a version containing that field, whichever leaf is in the log.

**Readers of raw entries are strict.** A verifier parsing leaf entries refuses an unknown version byte, and refuses a leaf whose `type` is anything other than `anthropic_access` or `cmek_preserve`.